**Asking for progress updates on an MCP request**

A caller that wants out-of-band progress updates on a request in the Model Context Protocol (MCP) 2026-07-28 adds an opaque token to the request's `_meta` metadata. Any `notifications/progress` notifications that follow carry the same token, which associates them with the original request. Sending the token is only a request for updates: the receiver has no obligation to send progress notifications, so the caller cannot count on getting any. The optional `_meta` key for this token is `progressToken`.